Last month Dmitri followed an old tutorial, installed a stale release of a library and lost an afternoon to mismatched examples. He wants his new agent project to start on a current release. The `/new-sdk-app` command, which sets up Claude Agent SDK applications as part of the agent-sdk-dev plugin in Anthropic's claude-plugins-official repository, makes version checking an explicit step.

Before installing, Claude is told to find the latest version with WebSearch or WebFetch, or by checking the package page: https://www.npmjs.com/package/@anthropic-ai/claude-agent-sdk for TypeScript and https://pypi.org/project/claude-agent-sdk/ for Python. It then informs the user which version it is installing. Dependencies are always to be the latest stable versions. Once installation finishes, Claude verifies the installed version and reports it, so Dmitri hears about the version both before and after the install.